An on-call operations engineer gets a message that the company's custom Zoom video app is down. He didn't write it, and from a terminal he wants to learn whether the server is answering at all.

Two copy/paste validation commands appear in the Video SDK runbook of the partner-built Zoom plugin, in Anthropic's `knowledge-work-plugins` repository. Both use the variable `VIDEO_SDK_BASE_URL` for the app's base address.

```bash
# 1) Verify signature/token endpoint responds
curl -sS -i "$VIDEO_SDK_BASE_URL/api/signature"

# 2) Verify app page is reachable
curl -sS -i "$VIDEO_SDK_BASE_URL"
```

The first command checks that the signature/token endpoint responds, and the runbook expects JSON back. The second checks that the app page is reachable, and the expected result is HTML from the app route. If either response differs from that, the engineer knows which route to look at first.